**Matching Claude spend to existing finance codes**

Finance teams that already track costs by a charge code or a client-matter number can have Claude Enterprise report its spend against those same codes. The organization's existing code is set on a project, and most project spend is then grouped by it. Anthropic offers this through project tags, which were in beta when the Claude changelog described them on November 6, 2026.